**A rate limit or server error during a model switch**

To verify a model chosen with `/model <name>` or requested by a connected app, Claude Code sends the API a minimal request. A rate limit, a server error or another refusal lacking its own wording can block that request, and the session then remains on the model it was using. Claude Code passes along the HTTP status and the server's explanation, and ends the line by saying that nothing was switched:

```text
API error: 429 <the server's explanation> · model not changed
```